**400 error partway through paginating service account workspaces**

*Q: My sync job pages through List Workspaces For Service Account on the Claude API. A cursor I got from `next_page` suddenly gives a 400. What invalidates it, and how do I recover?*

On `GET /v1/organizations/service_accounts/{service_account_id}/workspaces`, the `page` cursor has to match an active membership. If it doesn't, the API returns a 400 invalid-request error. Three events make a cursor stop matching: the membership is removed, the workspace is deleted, or the service account is archived. To recover, drop the cursor and restart pagination from the first page by calling the endpoint without `page`. If archiving was the cause, that fresh request returns an empty list, since memberships are returned only while the service account is active.